**If I tell Claude in Outlook "make my emails less formal", does it silently change my settings or go read my mail?**

Neither. When you say in Claude for Outlook chat how drafts should sound, Claude can propose a change to one line of the Writing style field, or to one sentence of a long line. A card shows the new text beside the text it would replace, and the change is saved only if you allow it. Proposing or saving a change does not start a read of your sent mail. To stop these proposals, turn off "Let Claude suggest improvements" under Instructions in Settings, and Claude will not propose changes.